**List Files (Claude API, beta Files API)**

List Files is the operation of the Claude API's beta Files API that lists files. Its method is `GET` and its path is `/v1/files`, with no `{file_id}` segment. It shares that path with the Upload File operation, and the two are told apart by HTTP method: List Files uses `GET`, whereas Upload File uses `POST`.

```http
GET /v1/files
```